**The Claude Platform Pricing page**

The Pricing page, https://platform.claude.com/docs/en/about-claude/pricing, holds Anthropic's full price list for Claude. It includes batch discounts and prompt caching rates. Batch API requests are 50% off. Prompt caching reads have no single rate, because the price differs by model: on Claude Mythos 5.1 a cache read costs $0.25 per million tokens (MTok), which is 2.5% of that model's $10 / MTok base input price, while on Claude Opus 5.6 it costs 5% of the base input price.